CMEK, short for customer-managed encryption keys, accepts only AWS KMS keys on Claude Platform on AWS. A qualifying key meets these conditions:

- It is a single-region KMS key.
- It lives in the same AWS account and region as the workspace it is attached to.
- Its key policy grants access to the `aws-external-anthropic.amazonaws.com` service principal.

Google Cloud KMS and Azure Key Vault keys cannot be registered.